Some Claude models in Microsoft Foundry can run on either Azure infrastructure or Anthropic infrastructure. Deploy one of those with **Default settings** in the new Foundry portal and it is set up as Hosted on Azure automatically. To decide yourself, for instance to get Hosted on Anthropic, use **Custom settings** instead. The versions offered there carry labels naming their hosting option, and you select among them in the **Model version** dropdown, found by expanding **Model version settings**.